**`awsPairs` in parent-supplied sandbox credentials**

`awsPairs` is part of `sandbox.credentials` in Claude Code, and it is forwarded restriction-only when it comes from parent settings, the settings a launching app passes to Claude Code. No parent-supplied pair goes through in a form able to re-sign. If a pair names one of the conventional AWS variables, Claude Code swaps it for an inert entry. That entry keeps the automatic pairing of `AWS_ACCESS_KEY_ID`, `AWS_SECRET_ACCESS_KEY`, and `AWS_SESSION_TOKEN` suppressed.